"Instead of patching one miss at a time, they're building the systems that patch themselves." The remark is about engineers at the social engineering defense company Doppel, who now put more time into new products and less into firefighting. It was made by Doppel's SVP of Engineering, Natasha Mohanty, in Anthropic's case study of the company's Claude-assisted self-healing defenses.